**Q: Change the URL slug on a published Claude directory connector. How?**

You can't. The slug is the value that determines your connector's listing URL, and for that reason it's permanent after publication. On the submission detail page at claude.ai/directory/manage, the slug is locked for a published remote MCP server.

Other identifying fields remain open. You can edit the display name, though renaming a published server affects existing users and needs re-review. The tagline, description, icon, company name, and website can also be edited and submitted for review. If you haven't published yet, pick a slug you're willing to keep.